Three engineers at a network monitoring vendor each call Claude from a different cloud. One of them keeps a spreadsheet of cloud IDs to email to Anthropic, hoping that the company's approved program will follow them.

Linked cloud accounts replace that spreadsheet. A linked cloud account is one that the organization has proved it administers, so that its Anthropic programs can apply there. The Verification Portal, where organizations request those programs, accepts three kinds: an AWS account, a Google Cloud project, or an Azure subscription. Each kind covers its own platforms. An AWS link reaches Amazon Bedrock and Claude Platform on AWS. A Google Cloud link reaches Claude Models on Google Cloud, both Anthropic managed and Google managed. An Azure link reaches Claude in Microsoft Foundry.

Linking grants no approval, so each program still needs its own, and a link can't bring a program to a platform that doesn't offer it.